"Can't check your organization's policy" is shown by Claude for Excel, PowerPoint, and Word when two things are true together. Claude could not load the organization's list of blocked Microsoft Purview sensitivity labels, and the device already knows that the organization blocks labels. The fix is to check the connection and then select "Try again". The message belongs to sensitivity label blocking, which is available on Enterprise plans.